**Q: Do I need to leave the MCP tunnel creation dialog to build a federation rule first? And is programmatic access on already?**

Programmatic access is off by default, and the rule can be made in place. While creating an MCP tunnel in the Claude Console (research preview), turn on the **Set up programmatic access** toggle and a **Federation rule** picker appears. Pick an existing rule that has the `workspace:manage_tunnels` scope, or click **Create federation rule** to create one inline.

The toggle is shown only when your role can manage federation rules. Otherwise the Console displays a notice in its place, and your tunnel stack uses the manual flow, where you supply the tunnel token and register a CA certificate yourself. The remaining creation steps are identical in both cases.